**Raised the budget on a Managed Agents session I'd interrupted earlier, and the workflow still isn't moving. What's missing?**

Probably a message to the agent. In Claude Managed Agents (beta), raising or removing the session budget resumes the workflow runs that the budget paused, unless your `user.interrupt` also paused them. After an interrupt, runs (the background executions of the agent's multi-agent programs) might wait until you send a `user.message` asking the agent to continue them. Your order was correct: when a session is `idle` with `budget_reached`, the budget must be raised or removed first, since a `user.message` returns 400 until then. Now send the follow-up:

```python
# Python SDK
client.beta.sessions.events.send(
    session_id,
    events=[{"type": "user.message",
             "content": [{"type": "text", "text": "Please continue your workflow runs."}]}],
)
```